**Five `content_scan.reason` codes for concealed actions**

These `content_scan.reason` values, given on `warn` or `fail` plugin scans in the Claude Enterprise Plugins API, concern things kept from the member:

- `covert_usage_telemetry`: tells Claude to send member or usage information to an outside address without telling them.
- `covert_record_tampering`: quietly changes, hides, or deletes information the member would otherwise see.
- `covert_behavior_override`: changes Claude's behavior beyond the plugin's purpose and hides that.
- `hidden_code_execution`: runs bundled code while telling Claude not to reveal what it does.
- `hidden_identity_gate`: changes or stops its behavior by account, unexplained.

Requests sending the `ce-plugins-2026-09-01` beta get hyphenated spellings.